**How does Claude know what arguments the bash tool takes if I never describe them? Feels like my definition is missing a piece.**

Nothing is missing. The Claude API bash tool is schema-less, which means you don't supply an `input_schema` (the field that describes a tool's inputs). The schema is built into Claude's model, and developers can't modify it. It defines two input fields that Claude sets when calling the tool: `command`, the bash command to run, and `restart`, which is set to `true` to restart the session. Your definition therefore stops at two fields:

```python
{"type": "bash_20250124", "name": "bash"}
```

Your effort goes into the handler that reads `command` or `restart` from each `tool_use` block and acts on it.